**How do I put PgBouncer in session mode for self-hosted Managed Agents?**

*We run our own PgBouncer in transaction mode and want to keep it through the self-hosted Claude Managed Agents 0.20.0 upgrade. Is changing one config line all it takes?*

The config line is half of it. Set `pool_mode` to `session` in `pgbouncer.ini`, or in your provider's settings if PgBouncer is managed, and include any override for your database or user.

```ini
pool_mode = session
```

Your servers then need to reconnect. Since you run PgBouncer yourself, stop it with its `SHUTDOWN` command and start it again. When PgBouncer changes mode without a restart, some API requests fail and sessions can stop answering for several minutes, unless you restart the servers. If you reload PgBouncer instead, restart your servers right after the change.